Claude API keys and Claude API access tokens should never be given to an agent in Claude Managed Agents (beta). The rule covers every environment, which is the sandbox configuration where the agent runs, so it applies whichever environment type or networking mode is in use. Storing the key or token in a vault, the place where Managed Agents credentials are otherwise kept, is no exception to the rule.